Suppose your git remote is on github.com and Claude mentions an issue from a project that is hosted somewhere else. The clickable link in Claude Code still points at github.com. The host comes from the repository that Claude Code identifies through your git remote, and the repository named in the mention doesn't change it. This is how Claude Code builds issue reference links for the `owner/repo#123` form.